**`engagementId` as the key for Contact Center state**

`engagementId` is the value by which a Zoom Contact Center app should persist its draft and workflow state. The Zoom plugin's Contact Center runbook, found in Anthropic's knowledge-work-plugins repository, gives this advice under its check on context switching, noting that a single app instance can receive multiple engagement contexts. It also warns developers not to assume only one active engagement for chat, SMS or email workflows.